Critical business logic can become trapped in legacy code that few people understand and even fewer can safely change. Anthropic describes two losses behind this situation. Staff turnover and organizational changes often cause documentation to disappear over time, and the original designers and implementers have often left with their contextual knowledge. Both points appear in The Code Modernization Playbook, where Anthropic discusses legacy engineering practices as the root cause of blocked digital transformation.